Fatima administers the Postgres database behind a university course-planning app. The developers ask her for somewhere to keep agent conversations so they survive redeploys, and she needs to know what shape the data takes.

The Claude Agent SDK offers a reference `SessionStore` adapter for a relational database or document store, and Postgres is its example. A `SessionStore` is the adapter through which the SDK writes session transcript entries (`append`) and reads them back (`load`). This adapter stores one row or document per entry, as JSON, ordered by a key assigned on insert. Ordering matters because `load` must return entries in the order they were appended.

The TypeScript code is in `examples/session-stores/postgres` in `anthropics/claude-agent-sdk-typescript`. The Python code is `postgres_session_store.py` under `examples/session_stores/` in `anthropics/claude-agent-sdk-python`. It is not published as a package, so the developers copy it, install their database client, and adapt it.